You change a project rule on disk while a Claude Code session is running, and Claude is still working from the earlier text. That happens because Claude Code doesn't reload its instruction file turn by turn. Two commands bring the new version into the current session: running `/compact`, or opening the file with `/memory`. Failing that, the updated `CLAUDE.md` applies once a new session begins.